Screenshots pasted into slides are how a car-sharing company's engineering manager reports on AI coding tools each quarter. Executives now want a trend line on delivery speed, a per-team view, and a side-by-side with the other assistants some developers use.

The Claude Code Analytics API supplies the Claude Code part of all three. It supports executive dashboards showing Claude Code's impact on development velocity, individual and team productivity tracked over time, and exported metrics for comparing Claude Code with other AI coding tools such as Copilot and Cursor.

Fetch one UTC day per `starting_at` value and store `num_sessions`, `lines_of_code.added`, `lines_of_code.removed`, `commits_by_claude_code`, and `pull_requests_by_claude_code`. The API reports only Claude Code usage on the Claude API, so Copilot and Cursor figures must come from elsewhere. On Claude Platform on AWS, view Claude Code usage on the **Usage** page in the Claude Console instead.